**Making uploaded files expire and listing only the ones you need**

To give an uploaded file a limited lifetime on the Claude API, pass `expires_in_seconds` at upload time and read `expires_at` on the file object. To narrow a file listing by ID, use the `ids[]` filter, and to move through a long listing, use `page` and `next_page`. All of these belong to the current response format of the Files API (`/v1/files`), which a request receives by omitting the `files-api-2025-04-14` beta header.